**A per-deployment or per-profile report won't work on AWS**

Before promising a cost breakdown by Claude Managed Agents deployment or by user profile, check where the organization is hosted. On Claude Platform on AWS, the Usage and Cost Analytics API (beta) has no values to offer for those fields. All rows there return `null` for the Managed Agents fields `deployment_id`, `environment_id`, `agent_id`, and `session_id`, and likewise for `user_profile_id`, `claude_tag_user_id`, and `claude_tag_category`, seven dimensions in total.